# Worked Example: Deciding What to Automate in an Essay Assignment

The Claude Academy course AI Fluency for Students holds that a fluent person makes thoughtful decisions about what to automate and what not to automate. This illustration applies that idea to a history student, Priya, who has an essay to write.

**Step 1: Break the assignment into parts.** Priya lists three jobs: working out her argument, testing that argument for weak spots, and putting her reading notes into a tidy order.

**Step 2: Decide for each part.** She is comfortable automating the sorting of her notes. She chooses not to automate the argument, since forming it is the skill she is trying to build. For the testing, she writes her draft first and then asks AI to raise objections that she can answer herself.

**Step 3: Check the choices against the definition.** The course describes AI Fluency as using AI effectively, efficiently, ethically, and safely. Priya asks herself whether her plan serves all four, and not only the efficiency she would gain from handing everything over.

**Step 4: Compare with the alternative.** Had Priya asked AI to produce the whole essay, it would have been acting as a tool that does work for her. In her plan it acts as a partner that helps her do her own work better, and moving students from the first relationship to the second is the stated goal of AI Fluency for Students.